**What happens on the Claude API when I send too many `speed: "fast"` requests? Asking before I write the error handling.**

The API returns a 429 error with a `retry-after` header. Have your handler wait the number of seconds given in that header before retrying.

Requests that set `speed: "fast"` use fast mode, and fast mode has rate limits of its own, separate from the standard rate limits. This holds for every model that has fast mode. Because the two sets are separate, headroom under your standard limits tells you nothing about how near you are to a fast mode limit, so track fast mode traffic on its own. Fast mode is not available on Claude Platform on AWS.